**Uneven gaps between retried Claude API requests from Java**

The time between two attempts of the same request is not a fixed number in the Anthropic Java SDK, which explains why the gaps can differ from one failure to another. Sometimes the pause is a short exponential backoff chosen by the SDK. At other times the Claude API response states how long to wait, and the SDK waits exactly as instructed. The instruction arrives in the `retry-after` response header.